A technical writer's help page tells customers to open the Claude directory and search for the company's connector by name. The product is being renamed next month, and he fears that any direct link he adds will break.

A direct link is safe. The connector's directory slug, the identifier at the end of its address, is fixed after publication and determines a permanent listing URL:

```text
https://claude.ai/directory/connectors/SLUG
```

He can replace the search instructions with that URL, or put it behind a **Connect to Claude** button, to send users straight to the listing.

When the rename comes, the team can change the display name via the dashboard. The URL slug can't be changed, so the address stays exactly as it was at publication, even if it contains the old product name.